**My agent rebuilds its tool list before each request, so the advisor comes and goes. Are there moments when it absolutely has to be there?**

There are: whenever an advisor call is pending. For the Claude API advisor tool (beta `advisor-tool-2026-03-01`), a call is pending in two situations, after `pause_turn` and when there is `tool_use` in the same turn. A request sent in either situation without the advisor in `tools` fails with a 400.

Make your list builder keep the advisor in both cases. Dropping it at other times carries a separate risk, since removal invalidates the thinking blocks already in the history and returns a 400 where the history-editing check is enforced, unless the `"drop_block"` setting is used. The safe practice is to remove the advisor only in new conversations.